**`gateway_api_format` in the Claude for M365 manifest**

`gateway_api_format` is a setting in the manifest of the Claude for M365 Office add-ins. It tells the add-in which API format the organization's LLM gateway uses. An LLM gateway is a service, such as LiteLLM, Portkey, or Kong, that routes requests to a chosen model provider. The setting accepts three values, which are the same three formats that Claude Code supports: `anthropic`, `bedrock`, and `vertex`. The default is `anthropic`.

```
gateway_api_format: bedrock
```